**My agent gets told "no" by our approval code with zero context. In Claude Managed Agents, is there a way to pass along what was wrong with the call?**

Add `deny_message` to the `user.tool_confirmation` event. The text is surfaced back to the agent, so the model knows why the call was refused and not only that it was. The field is optional and goes only with `result: 'deny'`.

Write the message as a concrete reason. For example, with the TypeScript SDK:

```ts
await client.beta.sessions.events.send(session.id, {
  events: [{
    type: 'user.tool_confirmation',
    tool_use_id: event.id,
    result: 'deny',
    deny_message: 'That command targets the main branch. Use a feature branch.',
  }],
})
```

`event` is the tool-use event with `evaluated_permission === 'ask'`, and its `id` fills `tool_use_id`.